**From reading about cost levers to running them**

After studying Anthropic's guide to balancing cost and intelligence on the Claude Platform, a developer may want code to execute. The hands-on version adds the guide's levers to a working agent singly, step by step, so each change arrives separately from the rest. It is a runnable notebook published as "Cookbook: cost optimization on the Claude API".